**Zoom Probe SDK upgrade checklist: pinning JS/WASM assets**

The Zoom plugin's upgrade checklist for the Zoom Probe SDK has an item on JS/WASM assets, meaning the SDK's JavaScript and WebAssembly files. It reads: "Pin JS/WASM assets to the same Probe SDK release and prevent mixed-version loading." Mixed-version loading is the case where assets from different releases are loaded together. The Zoom plugin is a partner-built Claude plugin for Zoom integrations, kept in Anthropic's knowledge-work-plugins GitHub repository.